Up to 100 workspace IDs can be listed when choosing which workspaces an Anthropic OpenTelemetry destination covers or skips. The IDs have the form `wrkspc_...`, can appear in any order, and go in the `workspace_ids` set of either `include` or `exclude`. Giving no IDs has opposite effects: `exclude` then covers every workspace, while `include` covers none. The third option is `all`. These three optional attributes belong to `workspaces` on the `anthropic_beta_telemetry_destination` resource of the Anthropic Terraform provider.

```terraform
workspaces = { exclude = { workspace_ids = ["wrkspc_..."] } }
```